Ingrid is the only front-end developer at a logistics company. Each internal tool has its own buttons and colors, and she wants one shared kit of parts and style values that is ready to turn into code, preferably using libraries her team already knows.

Subframe, a UI design plugin in the Claude marketplace, lets users build a design system, the shared set of components and style values that screens draw from. Its listing names two ingredients. The first is code-ready headless components, with Radix, shadcn and Base UI named as the options. The second is design tokens, the reusable style values, which Subframe keeps in a theme. Ingrid could set up her components on Radix, shadcn or Base UI, place the tokens in a theme, and have new screens designed from those same pieces.